Ravi has registered integrations on his company's self-hosted GitHub before, and he remembers ticking permission boxes one by one and copying secrets between browser tabs. He expects the same chore for Claude Code, and he also knows the corporate network sometimes interferes with browser redirects.

Claude Code's guided setup for GitHub Enterprise Server (GHES), available for Team and Enterprise plans, removes most of that work. It generates a GitHub App manifest, which is a pre-filled definition of the app, and redirects him to the GHES instance, where the app is created in one click.

If his environment blocks the redirect flow, a manual setup is available as the alternative: after clicking **Connect** or **Add instance**, he selects **Add manually** instead of **Set up automatically**. Ravi needs the Owner or Primary Owner role in the Claude organization and permission to create GitHub Apps on the instance.